A UX designer is debating whether her app needs a dropdown that lets customers pick which AI does the work. Some teammates call it a feature, and others call it a burden.

Rocket (Rocket.new), a website generator built on Claude, decided against offering that choice. In Anthropic's case study, CEO and co-founder Vishal Virani said: "Instead of giving a choice of model to the user and increasing the cost, we decided to use a combination of multiple models for different purposes to optimize cost and speed."

Co-founder and COO Deepak Dhanak added the reasoning about model strengths. "Not every model is good at everything," he said. "After thousands of experiments, we decided to be a deterministic platform and have an opinion about which model to use and when." On Rocket, the system selects the model for each task itself.